Once an order ships, a furniture store's shopping assistant on Claude Sonnet 5.5 should stop offering its cancel-order tool and begin offering a track-parcel tool. The developer's shortcut is to rebuild the `tools` array with one entry gone and another added, and the next request no longer matches its earlier reasoning.

The set of `tools` is part of what each `thinking` block's `signature` records under preserved thinking on the Claude API. Changing that set mid-conversation counts as an edit: the request fails with a 400 error by default when the check is enforced, or loses the reasoning under the opt-in `drop_block`.

Adding or withdrawing a tool has an append-only form that keeps the thinking valid. Use `tool_addition` to bring in track-parcel and `tool_removal` to withdraw cancel-order, with the tool's entry left in `tools`.